# Upgrade checklist: repository and MCP checks for Claude Code 2.1.285

Work through this list when moving a project to Claude Code 2.1.285 (September 29, 2026). Each item matches a behavior change in that release.

**For `/ultrareview` uploads on macOS and Linux**

1. Confirm that git is version 2.31 or newer. The release made that the minimum for uploading a local repository.
2. Check how the checkout was created. One made with `--separate-git-dir` is refused.
3. Check the current branch. If it is a symbolic ref, the checkout is refused with an explanation. Other symbolic refs are simply omitted from the upload.
4. Note whether the clone is partial. On git 2.31 or newer it is sent as a snapshot of the working tree.

**For MCP (Model Context Protocol) servers**

5. Search your server names for `widgets` and near spellings like `widgets_`. The name became reserved in cloud sessions and on self-hosted runners, where your own server under it no longer loads. Give it a different name.
6. Review servers set to `alwaysLoad` through `--mcp-config`, the Agent SDK or a plugin. The server-level setting stopped overriding a tool's own opt-out. Any tool whose `_meta['anthropic/alwaysLoad']` is false remains deferred, so look for that value when one tool on an `alwaysLoad` server is still deferred.

Finish by running `claude --version` to confirm the installed version.